The `low` and `medium` effort levels can lead Claude Sonnet 5.5 to check in with the user before an agentic coding task is done. The model might pause to confirm a plan, ask a question it could answer itself, or stop after one part of a multipart task to ask whether to continue. Effort is the main control for how much the model thinks, and a higher level is the first fix to try.